**Q: I assumed `agentpolicy stop --all` freezes my agent everywhere, including at the Managed Agents API. Correct?**

No, its reach is local. In the openshell-policy reference of claude-quickstarts, the command halts only the sandboxes that this host's OpenShell gateway lists. Pollers on other hosts and the same agent's sessions on cloud environments are untouched, and nothing is held at the Managed Agents API. Even on one host, a stop is just a line in one ledger file, so a dispatcher reading a different ledger will not see it. Run `stop` with the dispatcher's own config; with no config it refuses to run. It prints the ledger it wrote to.